New connect tokens go out before anything else when a connect token leaked and a check of your Claude Enterprise MCP tunnel also finds your certificate authority (CA) revoked. This assumes that every certificate and token on the tunnel was accounted for, since an unknown one means responding to a compromise instead. Until a replacement CA is in place, calls keep failing. With any needed tokens deployed, the engineer moves on to the steps in **If the CA was revoked**.